**Check registry settings before upgrading Claude Code on Windows**

A failed launch on Windows can come from a broken managed value in the registry, and a setting in `managed-settings.json` can lose out to a higher-ranked registry policy. Both points were behind a warning in Claude Code 2.1.331 (November 23, 2026), which altered start-up for Windows machines with registry-based managed settings and told administrators to review them ahead of the upgrade. The policy that ranks above `managed-settings.json` is the one under `HKLM`.